**How an MCP server announces that it can return tasks**

A Model Context Protocol server that wants to answer slow requests with a durable task handle first has to make its support for the Tasks extension known to clients. It adds the extension's identifier to the capabilities it reports:

```json
"result": {
  "capabilities": {
    "extensions": {
      "io.modelcontextprotocol/tasks": {}
    }
  }
}
```

This `result` object belongs to the server's response to `server/discover`.